**Isn't `workspace_id` just a safety check? A colleague says it changes what my key can do.**

Your colleague is right for one kind of key. In the Anthropic Terraform provider on the Claude API, `workspace_id` normally only verifies the workspace that the credential already acts in. A personal or service account key scoped to the organization is the exception: it acts in the workspace you name, and can then manage Claude Managed Agents resources, which it otherwise can't.

```hcl
provider "anthropic" {
  organization_id = "00000000-0000-0000-0000-000000000000"
  workspace_id    = "wrkspc_00000000000000000000000"
}
```

If the key can't use that workspace, the provider stops with an error. For such a key to manage workspaces themselves, its user or service account needs the admin organization role. Service accounts, workspace service accounts and federation resources remain off limits to it.